**Which resource types can I attach when targeting a self-hosted Claude Managed Agents environment, and can I click through all of it in the Console?**

Exactly one type is accepted: `memory_store`. Resources of type `file` and `github_repository` are rejected with a 400. The rule is identical whether you create a session or a deployment against the self-hosted environment.

The Console won't get you all the way for deployments. Its deployment form offers no memory stores when the target is self-hosted, so attach the store through the API or an SDK. Even `memory_store` has platform exceptions: self-hosted sessions can't use one on Claude Platform on AWS or on Claude Models on Google Cloud (Anthropic managed).